**Recognizing a workspace-level override**

A workspace can have its own stored value for a limiter type such as `input_tokens_per_minute_cache_aware`, and that stored value is called a workspace-level override. By default, the Anthropic Terraform provider's `anthropic_workspace_rate_limits` data source lists only limiter types that have one. Once `include_inherited` is `true`, inherited organization values are listed too, and the overrides can be told apart by their origin marker. The marker for a stored override is `items.limits.source.workspace`, an attribute that is always `workspace`.

```hcl
data "anthropic_workspace_rate_limits" "mixed" {
  workspace_id      = var.workspace_id
  include_inherited = true
}

output "override_markers" {
  value = data.anthropic_workspace_rate_limits.mixed.items[0].limits[*].source.workspace
}
```